At three in the morning, Aisha followed her team's written recovery steps for a failing service and found that step four no longer matched reality. She now suspects that other procedure documents have drifted too, but there are dozens and nobody has time to reread them all.

The Agent SDK workshop (anthropics/agent-sdk-workshop) suggests a Runbook auditor for this situation. A runbook is the kind of written operating procedure Aisha was following, and the agent checks runbooks against recent incidents to determine which ones are stale.

The idea calls for the `ops` and `knowledge` tool categories plus one sub-agent, `verifier`. It works with the workshop's existing tool library, so Aisha can build it from those pieces and skip writing a new tool.